Ines wants her agent to be quick, so her instinct is to begin with the smallest model and tune from there. She isn't sure that is the right starting point for a speed experiment.

The Claude Cookbook notebook "Latency Optimization on the Claude API" (November 2026) starts elsewhere. It works with three models, defined in Python:

```python
OPUS, SONNET, HAIKU = "claude-opus-5-5", "claude-sonnet-5-5", "claude-haiku-5-5"
```

Its baseline is Opus 5.5 at its default medium effort. Opus 5.5 gets most of the notebook's tasks right, and there's no point speeding up a configuration that can't do the work in the first place. The other levers then focus on bringing that baseline's latency down. Ines can do likewise by first picking a configuration that handles her tasks correctly.